**I thought all the Managed Agents features landed in the C# Anthropic.Bedrock package at once, back in April 2026. Why is my 0.3.0 install missing webhooks and deployments?**

They came in stages. The Anthropic C# SDK's Anthropic.Bedrock package added them as follows:

- 0.3.0 (2026-04-08) added support for Claude Managed Agents.
- 0.6.0 (2026-04-23) added the CMA (Claude Managed Agents) Memory public beta.
- 0.8.0 (2026-05-06) added Managed Agents multiagents and outcomes, webhooks and vault validation.
- 0.10.0 (2026-06-09) added Managed Agents deployments and environment variable credentials.

Webhooks therefore need 0.8.0 and deployments need 0.10.0. Support for Claude Managed Agents on Amazon Bedrock was a later, separate addition in 1.1.0 (2026-12-01).